# Placement Rules and Validator Checks Compared in the instrument-data-to-allotrope Skill

The Field Classification Guide of the instrument-data-to-allotrope skill (bio-research plugin, anthropics/knowledge-work-plugins) describes two aids for correct nesting in Allotrope Simple Model (ASM) output. One is a quick reference for deciding where a field goes. The other is `validate_asm.py`, a script that checks output for nesting issues.

The quick reference sorts each field by its subject, which is one of four things: the measured sample, the instrument's settings, a measurement value, or the type of a transfer operation. The validator works from the opposite direction and looks for five kinds of mistake. Four of them can be set beside a subject:

| Subject of the field | What `validate_asm.py` checks for |
|---|---|
| The sample being measured | A missing `sample document` wrapper |
| Instrument settings, standard | A missing `device control aggregate document` wrapper |
| Instrument settings, vendor-specific | A missing `custom information document` for vendor fields |
| Transfer operation type | Liquid handler data with separate transfer types instead of paired records |

The remaining check is for fields incorrectly flattened on measurements, meaning fields placed directly on a measurement when they should be wrapped in a nested document.

Instrument settings take two rows because the guide divides them. A standard setting goes in the `device control aggregate document`, and a vendor-specific one goes in the `custom information document`. In the guide's example, the vendor fields of a liquid handler are nested this way:

```json
"device control document": [{
  "device type": "liquid handler",
  "custom information document": {
    "probe": "2",
    "pod": "Pod1",
    "source labware name": "Inducer",
    "destination labware name": "GRP1"
  }
}]
```